# The Daily brief quickstart: an unattended agent on Claude Managed Agents

Daily brief is one of the quickstarts in the `managed-agents` folder of Anthropic's GitHub repository anthropics/claude-quickstarts. Every weekday morning the agent reads its user's Slack channels and GitHub pull requests, works out what that person would act on today, and posts one short brief to a Slack channel.

The agent runs on Claude Managed Agents, agents that Anthropic runs for the developer, as a scheduled deployment. The user has no server to keep alive. Six files, applied with the `ant` CLI command `ant apply`, define the agent, its sandbox, its schedule, its memory, its spending cap and its credential vault.

The project's README says that most of the design is about "failing well when nobody is watching." Four mechanisms serve that aim. Each source has a bookmark, so a late or skipped run loses nothing. A ledger keeps the agent from repeating yesterday's items. A source that could not be read is reported as unreadable, never as a quiet day. The post is confirmed before anything is recorded.

The bookmarks and the ledger are files that the agent loads early in each run. The run steps form the body of `agents/daily-brief/agent.md`, which tells the agent to read `preferences.md` fresh first and to stop if that file says stop. It is then told to read its state:

- `bookmarks.json`, which records where each source was last read
- `ledger.md`, which records what was already reported
- `notes.md`
- the last run record